Nine tools give AI agents access to Mastercard's developer platform through one Claude marketplace plugin. Going by their names, one concerns services (`get-services-list`), and three concern documentation (`get-documentation`, `get-documentation-section-content` and `get-documentation-page`). Two concern API operations (`get-api-operation-list` and `get-api-operation-details`), and three concern integration guides (`get-oauth10a-integration-guide`, `get-oauth20-integration-guide` and `get-openfinance-integration-guide`). Together they make up the tool list of the Mastercard Developers plugin.